Office staff at a school complain that Gabriela's staff directory tool prints a wall of raw timestamps, bare ID codes and internal fields. She needs to know what readable output should look like.

Her MCP server is on v1 of `@modelcontextprotocol/sdk`, the version covered by the Node/TypeScript guide in the mcp-builder skill of anthropics/skills; the guide is only for projects already on v1. For Markdown, the human-readable output format, it gives five rules. Use headers, lists and formatting for clarity. Convert timestamps to human-readable form. Show display names with IDs in parentheses. Omit verbose metadata. Group related information logically.

The guide's user search example applies the header, list and name rules:

```typescript
for (const user of users) {
  lines.push(`## ${user.name} (${user.id})`);
  lines.push(`- **Email**: ${user.email}`);
  if (user.team) lines.push(`- **Team**: ${user.team}`);
  lines.push("");
}
```

Each person gets a heading with the ID in parentheses, and their details sit together beneath it.